**Sample postmortem: a strict request filter stops all agent work in self-hosted Claude Managed Agents**

*Setup.* In this illustrative incident, a team runs a self-hosted Claude Managed Agents server whose inference provider (the service that answers model calls) is the Claude API. They point `ANTHROPIC_BASE_URL` at an in-house proxy, and the proxy refuses any request body field that isn't on its list.

*Impact.* No model call succeeded, in any session.

*Cause.* The list lacked one field that the server adds to the body:

```json
{"metadata": {"user_id": "cma-server"}}
```

A proxy or gateway of your own has to accept `metadata.user_id` on the calls that carry it. Those are calls to the Claude API, to Microsoft Foundry, and to a model gateway that accepts the same requests as the Claude API. Rejecting the field fails every model call.

*Why testing missed it.* The team's test server called Amazon Bedrock. The field is never sent there, nor to Claude Models on Google Cloud (Google managed), nor to a model gateway that takes another request format.

*Fix.* The proxy now accepts the field. Setting `inference.metadata.user_id` would not have helped, because it only replaces the value with an identifier that you choose.

*Findings for the proxy's owners.*

- The default value, `cma-server`, is the same on all servers and says nothing about the deployment, its users, or its sessions.
- When a proxy or model gateway passes a call on to another provider, `metadata.user_id` can go along.
- Because `ANTHROPIC_BASE_URL` names the proxy, it also receives the `anthropic-managed-agents-*` headers with session, agent, and environment IDs. Your server generates those IDs. They contain no name and no content, but they encode when each was created.